A host application that displays MCP Apps, the interactive interfaces sent by Model Context Protocol (MCP) servers, has four jobs to cover: rendering each app in a sandboxed iframe, passing messages, proxying tool calls and enforcing security policy. The MCP Apps SDK includes one module that takes on all four, named App Bridge or AppBridge. For a demonstration of the integration, the ext-apps repository has an example called `basic-host`.